**Q: I'd like to see who's spending what on Claude Code through Bedrock, and also be able to cap individual people. Is there one thing that handles both?**

A Claude apps gateway, which you host yourself, covers both needs. On Amazon Bedrock, Google Cloud's Agent Platform, and Microsoft Foundry, it gives you three things for Claude Code: usage attributed to each user, OTLP metrics that include token counts, and spend limits set per user.

When spending reaches a cap you configured on the gateway, the developer sees a spend limit message and their requests are blocked. Access returns after you raise the cap, or after the cap resets, provided it's above $0.